**Q: Does Anthropic's small-business plugin show anywhere what happens when I log a meeting and one of the people on it isn't in HubSpot yet?**

Yes. The crm-autopilot skill in Anthropic's small-business plugin, published in the GitHub repository anthropics/knowledge-work-plugins, includes a worked example named `log-call-happy-path.md`. It walks through the skill's call path, which takes a finished calendar meeting and logs it to HubSpot. In the scenario, a 30-minute Google Meet titled "Acme — technical deep dive" has three attendees: the user, Sarah Lin and Ben Rivera. Sarah is already a HubSpot contact on the "Acme Q2 Expansion" deal, and Ben is not in HubSpot. These people, the company and the deal are made-up sample data used to illustrate the flow.